`"default"` and a list are the two forms of `fallbacks`, the field for the Claude API's server-side fallback beta, which retries classifier-refused requests on another model. They differ in who's in control.

| | `"default"` | List |
| --- | --- | --- |
| Model choice | The refusal's category picks one model | You name up to three, tried in order |
| Routing | Set per model by Anthropic, which can change it | Yours |
| Settings | No entry to hold them | One entry per model |
| `server-side-fallback-2026-07-01` | Accepted | Accepted |
| `server-side-fallback-2026-06-01` | 400 error | Accepted |